**`client.beta.agents.update()` in Python**

`client.beta.agents.update()` in the Python SDK changes a Claude Managed Agents (beta) agent, including its model. It takes the ID and the version of an agent that was retrieved earlier, plus the new `model` object. Here `agent` is that retrieved agent, and the call sets Claude Opus 5.6 with an effort level and an inference geo pin:

```python
updated_agent = client.beta.agents.update(
    agent.id,
    version=agent.version,
    model={
        "id": "claude-opus-5-6",
        "effort": "medium",
        "inference_geo": "us",
    },
)

print(updated_agent.model)
```

The returned object's `model` attribute shows the resulting model value.